**Claude Tag API: status and availability**

The Claude Tag API is the part of Claude Platform that sets up and reads Claude Tag's settings records for Slack channels and workspaces. It is in beta, and its beta header is `experimental-claude-tag-2026-10-21`. Access is limited to Claude Enterprise organizations, so an organization of any other kind can't use its endpoints, such as List Slack Channels or Get Slack Workspace.